**Choosing a Windows UI for top performance or C++ code with the Zoom Video SDK**

When best performance is the requirement for a Zoom Video SDK app on Windows, the deciding factor is the Canvas API, through which the SDK does the rendering itself. For a team whose codebase is C++, what matters is avoiding interop overhead. Both needs lead to the same answer in the decision matrix of the UI Integration Guide for Zoom Video SDK Windows, a document in the Zoom plugin of Anthropic's knowledge-work-plugins repository: Win32, the native C++ option.